While assembling a request body by hand, a contractor cannot remember whether the team label and the time limit belong beside the SQL text or one level higher.

They go one level higher. In the bigquery-api skill of claude-tag-plugins, the `configuration.query` object on BigQuery's `jobs.insert` holds `query`, `useLegacySql`, `parameterMode`, `queryParameters`, `destinationTable`, `createDisposition`, `writeDisposition`, `priority`, `allowLargeResults`, `maximumBytesBilled` and `defaultDataset`. Three fields sit directly in `configuration`, as siblings of the `query` object: `dryRun`, `labels` and `jobTimeoutMs`.

```json
{
  "configuration": {
    "query": {
      "query": "SELECT ...",
      "useLegacySql": false
    },
    "dryRun": false,
    "labels": {"team": "data"},
    "jobTimeoutMs": "600000"
  }
}
```

The word `query` appears twice: the outer one is the object, and the inner one is the SQL string. The reference's example writes `jobTimeoutMs` as a quoted string.